**I thought a Claude project was the only place to keep reference files for Claude. My lab notes live on a cloud drive, so am I stuck copying them over?**

No, a Claude project is just one of three possible homes. A folder of files that Claude can reference for context can be a Claude project, a connected third-party cloud drive, or a folder on your own computer. Your drive qualifies once it is connected.

The folder approach is meant for context that you want Claude to access selectively. Your choice of location affects how selective it is, though. Normally Claude reads a file when the task needs it, but inside a Claude project it can read all of the files in every chat.